**From a finished design to working code**

A product designer has a checkout screen ready in Cowork in Claude Desktop. Her routine so far has been to write a long description by hand so the screen can be built in the team's repository.

Cowork has an option for this step, added in Claude Desktop v3.1623.0 (2026-10-20): Hand off to Claude Code. She opens the menu under the design's name and chooses it. The option either opens Claude Code with a prompt to build the design in her codebase, or gives her the prompt to paste.

The prepared prompt replaces her handwritten description. When she gets it as text, she pastes it into Claude Code to have the design built.